An assets under management (AUM) figure must not be passed off as the full portfolio picture, according to the `/pre-meeting` skill of Anthropic's Claude for Financial Advisors plugin. Some portfolio systems return no holdings and only run reports, so Claude first tries a report: QTD for quarterly reviews, YTD or 1yr for annual, the advisor's window for ad hoc. When that is impossible or yields no data for the period, Claude gives AUM (taken from the custodian if connected) and labels performance, drift, fees and flows "— pending [system] report". The governing rule file is:

```
${CLAUDE_PLUGIN_ROOT}/partials/rules/report-only-systems.md
```